A birdwatching journal app keeps a small table in its config that says which Claude models each platform feature may be paired with. The row for Dreams was filled in during June 2026, and the developer has been steering clear of Claude Sonnet 5 and Claude Fable 5 for it ever since.

The row is out of date. On July 10, 2026, Dreams, a Claude Platform feature in research preview, added both Claude Fable 5 and Claude Sonnet 5 (`claude-sonnet-5`) to its supported models. Claude Opus 5 followed on August 1, 2026.

The developer can add those models to the row and try Dreams with the Claude Sonnet 5 model that the app already uses. Support was announced model by model, and Dreams was still labeled a research preview on both dates, so the table should record that status too.